An administrator who wants Claude kept off websites in Claude Desktop's built-in browser unless they are explicitly allowed can change the default site policy from `allow` to `block`. People using the app keep the ability to view every site, because only Claude is restricted. With the blocking policy in force, an allowed site opens whether or not it appears in `allowedEgressHosts`. In Claude Desktop on 3P (third-party deployments), this setting is the enum key `builtinBrowserDefaultDomainPolicy`, supported since 2.2553.0, and leaving it unset gives `allow`.